# Questions and answers: long-running tool runners in TypeScript

These answers cover `anthropic.beta.messages.toolRunner()` in the Anthropic TypeScript SDK. The compaction questions assume `betas: ['compact-2026-09-04']`, the beta in which a summary replaces earlier messages at a time you choose.

**How does a slow tool learn that the run was cancelled?**
When the runner has an abort signal, the tool's `run` method finds it on its second argument:

```ts
run: async (input, context) => {
  context?.signal?.throwIfAborted();
  const result = await fetch(url, { signal: context?.signal });
  return result.text();
},
```

The first line throws `AbortError` if the cancellation preceded the call to `run()`. Giving the signal to `fetch`, or another downstream operation, allows cancellation midway through.

**Can I tell the summary what to preserve?**
Yes. `compactBeforeNextTurn()` shares its config with the `compaction` param of `messages.create()`:

```ts
runner.compactBeforeNextTurn({ type: 'summarize', instructions: 'Keep the page URLs found so far.' });
```

**What if I schedule a compaction twice?**
A second call made before the compaction runs overrides the pending one.

**My runner sets `stop_sequences` and `output_config.format`. Must I remove them first?**
No. The API rejects `compaction` combined with `context_management` or with reply-shaping params: `stop_sequences`, a forcing `tool_choice` (`any` or `tool`), and `output_config.format` or the deprecated `output_format`, including the `output_config.format` in any `fallbacks` entry. The reason is that a compaction request returns only the compaction block. The runner leaves these params off that one request and resends them afterwards. A `compact_*` edit in `context_management` is different, since it makes `compactBeforeNextTurn()` throw.

**Do I lose the history if no summary comes back?**
No. The runner logs a warning and keeps the messages exactly as they are.